**Q: So in the commerce-agents merchant agent, guardrails are checked once when a change is staged, and approval just pushes it through?**

No, the check happens twice. The function `check_guardrails`, in `changes.py` of the `merchant_agent` package in anthropics/commerce-agents, runs when a change is staged and runs again when the change is applied. Staging is central to this agent, since Anthropic's README for the repository says that every merchant write is staged until a person approves it.

The same module holds `ChangeLedger`, which is in-memory. The guardrail limits are settings in `MerchantAgentConfig` (`config.py`), and the apply and discard gates are in a separate module, `gates.py`.